Eligibility for zero data retention covers letting Claude read and change files over the Messages API, although Covered Models are subject to restrictions. The tool involved is client-side, meaning it is run in your environment. On the API, the applicable case is a `/v1/messages` request that carries the `text_editor` tool, known on Claude Platform as the text editor tool.